**Two Vertex projects, same code, only the new one fails**

*Both call Claude Opus 5.5 and rewrite earlier messages. The recent project gets "bound to a different conversation". Should I route everything through the old project?*

That won't protect you. On Claude Opus 5.5, with `prefix_mismatch_behavior` unset, the history-editing 400 (a thinking block resent after its conversation changed) is possible rather than certain. On Amazon Bedrock and Vertex, that possible 400 applies to accounts and projects that first used Claude there on or after August 31, 2026. Earlier ones might get it or might not.

So an older project is never ruled out, and the repair is identical for every account: strip thinking blocks or resend with the beta `"drop_block"` setting, then stop editing history.